A company that runs Claude on Amazon Bedrock, or through Claude Models on Google Cloud (Google managed), should check whether it has a Business Associate Agreement (BAA) with Anthropic before planning around EFS. If such an agreement exists, neither of those platforms currently offers the program to that company. EFS stands for Enterprise Frontier Safeguards, a beta offering from Anthropic.